**Which delete failures for an External Storage can I fix myself, and which need Anthropic?**

Read `error.details.error_code` on the failed Admin API delete. An External Storage is Anthropic's record of your Google Cloud Storage bucket in Enterprise Frontier Safeguards customer-owned storage (beta).

`external_storage_in_workspace_policy` is yours to fix. Your organization's policy lists the bucket, so take it out of the policy in the Claude Console and send the delete once more.

`external_storage_in_use` goes to your Anthropic account team. A workspace has used the bucket, and detaching won't help, since the status stays `active` or `draining` even after the last detach.